**Worked Example: Finding Endpoints for a Meeting Review Tool**

A developer wants a tool that shows a host's Zoom meetings and what happened in each. The Meetings API reference in the Zoom plugin for Claude (`anthropics/knowledge-work-plugins`) supplies the paths, all relative to `https://api.zoom.us/v2`. Operation IDs, the names of the operations, appear in parentheses.

**Hosts and their meetings.** Active or inactive host reports come from `GET /report/users` (`reportUsers`). For one chosen user, `GET /report/users/{userId}/meetings` (`reportMeetings`) supplies the meeting reports.

**One meeting in depth.** Five reports take a meeting ID:

```
GET /report/meetings/{meetingId}
GET /report/meetings/{meetingId}/participants
GET /report/meetings/{meetingId}/polls
GET /report/meetings/{meetingId}/qa
GET /report/meetings/{meetingId}/survey
```

In order, these are `reportMeetingDetails`, `reportMeetingParticipants`, `reportMeetingPolls`, `reportMeetingQA` and `reportMeetingSurvey`.

**The summary.** Summaries have their own tag with three operations. The tool fetches one with `GET /meetings/{meetingId}/meeting_summary` (`Getameetingsummary`), which serves a meeting or a webinar. `DELETE` on that path removes the summary (`Deletemeetingorwebinarsummary`), and `GET /meetings/meeting_summaries` lists the account's meeting or webinar summaries (`Listmeetingsummaries`).

**The survey itself.** The survey report above is distinct from the survey operations, which share the path `/meetings/{meetingId}/survey` without the `/report/` prefix. There, `GET` retrieves the survey (`meetingSurveyGet`), `PATCH` updates it (`meetingSurveyUpdate`) and `DELETE` removes it (`meetingSurveyDelete`). If the host wants to edit the survey from the tool, the `PATCH` call is the one to use.

The reference is meant for endpoint discovery and inventory. For orchestration patterns it points to its `../examples/` directory, which is not the canonical source of path names.